A junior analyst brings two pitches to review: a disliked retailer she thinks the market has misjudged, and a popular stock she wants to bet against. She asks what extra bar each must clear. The idea-generation skill in Anthropic's anthropics/financial-services repository sets one for each. A contrarian idea, which goes against the prevailing view, needs a catalyst, an event that realizes the value. The skill's reason is that "being early without a catalyst is the same as being wrong". A short idea, which profits if the price falls, needs higher conviction, because according to the skill "timing is harder and risk is asymmetric". The analyst should therefore name a catalyst for the retailer and hold the short pitch to a higher level of conviction.